**The `ce-connectors-2026-09-16` beta header**

`anthropic-beta: ce-connectors-2026-09-16` must accompany every request to the Connectors API, the Admin API surface for connectors and connector requests. Without the header, the endpoints return 404 Not Found. The API is in beta for Claude Enterprise organizations, and those with HIPAA readiness enabled can't use it. This cURL read uses a Compliance Access Key with `read:compliance_org_data`:

```bash
curl --fail-with-body -sS \
  "https://api.anthropic.com/v1/organizations/connectors" \
  -H "x-api-key: $ANTHROPIC_COMPLIANCE_ACCESS_KEY" \
  -H "anthropic-version: 2026-10-21" \
  -H "anthropic-beta: ce-connectors-2026-09-16"
```